# Support Reply: "I Interrupted the Session and the Agent Went Quiet"

**Customer's report:** "We use Claude Managed Agents with dynamic workflows. I interrupted a session during a run. Our webhook handler recorded nothing about the run, and the agent never told us the outcome."

**Reply:**

Both symptoms match how workflow runs behave in the current beta. A workflow run is the background execution of a program that your agent wrote to run other agents.

First, the handler. Run events don't trigger webhooks, with or without an interrupt. Read the session's event stream, which is the primary thread's stream, or list the session's events. Status events from the run's threads appear on that stream as well.

Second, expect gaps there after an interrupt. The pause might not produce `workflow_run.status_idle`, and a later resume might not produce `workflow_run.status_running`. A display built on those two events alone can show an outdated state.

Third, the silence. Once `workflow_run.status_ended` arrives with the run's `result`, the agent normally gets a turn to read how the run ended. The timing of that turn depends on the situation:

- **After an interrupt:** it might not come.
- **At the session's budget:** it comes later.
- **While the primary thread waits on your client:** it comes later, though with async tools the agent can read the ending while a call is waiting.
- **After an archive or termination:** it doesn't come.

Your case is the first one, and you have two ways forward. Send a `user.message` so that the agent responds, or find the run's `workflow_run.status_ended` in the listed events and read `result` yourself.